**Tool search tool and the prefix cache**

The tool search tool on the Claude API lets Claude discover deferred tools, meaning tools marked with `defer_loading` that are left out of the system-prompt prefix. Each discovered definition is appended inline to the conversation history as a `tool_reference` block. Because nothing in the prefix is altered, the prefix cache built by prompt caching is preserved. An application can use tool search to load tools on demand without breaking its cache.